SK Telecom, one of the largest telecommunications operators in South Korea, trained a custom fine-tuned Claude model to improve its customer support workflows. Eric Davis, Vice President of its AI Tech Collaboration Group, reported a 73% increase in positive feedback for agents' responses and a 37% improvement in key performance indicators for telecommunications-related tasks. His figures appeared in Anthropic's July 10, 2024 announcement of Claude 3 Haiku fine-tuning in Amazon Bedrock.